Showing users a summary of Claude's thinking before the answer is not limited to Opus and Sonnet. An application on `claude-haiku-4-5-20251001` or `claude-haiku-5-5` can do it, as can one on `claude-mythos-preview`, `claude-mythos-5`, `claude-mythos-5-1` or `claude-mythos-5-2`, or on `claude-fable-5`, `claude-fable-5-1` or `claude-fable-5-2`. These nine Haiku, Mythos and Fable models support the Claude API feature called streaming thinking summaries.